A headless bot written in C++ that needs raw media access from a Zoom meeting points to the Linux version of the Zoom Meeting SDK. A C++ desktop application with the same need for raw media points to the Windows version. This mapping comes from the platform guide list in `build-zoom-meeting-sdk-app`, the Meeting SDK skill in the partner-built Zoom plugin found in `anthropics/knowledge-work-plugins`.